Claude in Excel creates charts from a written description. It sets up helper tables when the chart needs them and will rebuild the chart if the first version isn't right. A sample request reads: "Create a waterfall chart showing the Q3 deferred revenue rollforward—beginning balance, bookings, revenue recognized, adjustments, and ending balance."